Hannah, a platform engineer at an online bookshop, set `forceLoginMethod` to `"console"` for Claude Code and assumed that everyone would now get an API key. Then a teammate's sign-in failed, he retried, and he was able to choose the Console option that creates no key.

With only `forceLoginMethod` set to `"console"`, that path stays open: developers can retry a failed sign-in and pick the keyless option. The setting that removes it is `forceLoginOrgUUID`. When any settings file sets it, Claude Code drops the keyless Console option from the login screen in the sessions that file applies to. For her fleet, Hannah deploys it in managed settings with the Claude Console organization ID.

One gap remains even then. Developers can still use an Anthropic profile they already have, or create one with `ant auth login`.